Claude Haiku 5.5 returns a 400 error when a request uses the computer tool version `computer_20250124`, one of the ways code written for Claude Haiku 4.5 can break. Anthropic's recommended replacement depends on the platform. On the Claude API and Google Cloud, use:

```
computer_toolset_20260801
```

On Amazon Bedrock, use:

```
computer_20251124
```